A contributor adds an early rejection of a setting and says in the description that the server refused it anyway, but offers no evidence. The reviewer has to decide whether to take his word. REVIEW.md in the anthropics/terraform-provider-anthropic repository allows two kinds of otherwise breaking change, an error moved from apply to plan and a break that comes with a state migration, and each has conditions the pull request must show. When a condition is not met or not shown, the reviewer files the usual blocking finding and names the condition. Here the missing condition is that the pull request shows the failure on the base, either with the configuration and the API's error or with a test that pins it. The reviewer reports the change at the highest severity (Important, fix before merge) and names that condition.